**Checking how big a batch of reviews is before sending it**

A hotel group collects guest reviews each night and has Claude write a digest for managers. On busy weekends the combined text balloons, and the C# developer wants to know its size in advance so the job can be split when needed.

Token counting in the Claude C# SDK answers this. Tokens are the units in which Claude's input is measured, and `client.Messages.CountTokens` reports how many a request's input contains before the request is sent. The method takes a `MessageCountTokensParams` with a model and messages and returns a `MessageTokensCount`.

```csharp
MessageTokensCount result = await client.Messages.CountTokens(new MessageCountTokensParams {
    Model = "claude-opus-5-6",
    Messages = [new UserMessageParam { Content = nightlyReviews }],
});
long tokens = result.InputTokens;
```

The count arrives as a `long` in `InputTokens`, ready to compare with whatever threshold the digest job uses.